**Questions and answers about the Seismic MCP Connector for Claude**

*Which tools does the connector give Claude?*

It offers three. Two of them are named for generative search: `generative_search_for_answer_or_summary` and `generative_search_for_retrieving_contents`. The remaining tool is `generate_livesend_link`, the only one of the three whose name does not mention search.

*Where is the connector listed, and under what name?*

It appears in the Claude marketplace as the plugin called Seismic. The plugin's stated job is to link Claude with Seismic MCP so that generative search is available.

*What kind of access to Seismic does it provide?*

According to its Claude marketplace listing, access to Seismic is scoped and authentication is secure. The listing's wording is that the connector "provides secure authentication and scoped access to Seismic."

*What are Claude's responses based on when the connector is used?*

The marketplace listing says that they are grounded in approved content and tools. It presents this as the result of the authentication and scoped access, which it describes as "enabling Claude to generate accurate, context-aware responses grounded in approved content and tools."

*How do the tools relate to the plugin's stated purpose?*

Generative search is the purpose that the Seismic plugin's listing names in its tagline, and the same phrase opens two of the three tool names. One of those names ends in `retrieving_contents` and the other ends in `answer_or_summary`.